To stop Claude Code from asking about a particular tool use, such as reading `~/.zshrc`, add a rule string like `Read(~/.zshrc)` to the array of pre-approved tool uses. User, project, local and managed settings files all accept this array. If the rule sits in a project's `.claude/settings.json` and prompts continue, the workspace trust dialog may be the reason, since Claude Code applies those project rules only once the folder's dialog has been accepted. The array is `permissions.allow`, written as `{"permissions": {"allow": ["Read(~/.zshrc)"]}}`.